A freelance developer sells a small staff-departure tool to several clients who use Claude. It removed an administrator cleanly for a bike-share operator, yet the same step has no working equivalent for a publishing house. He suspects a bug in his code.

The difference lies in the organization type. The Admin API, which manages organization members programmatically, treats admin removal in two ways. In a Claude Console organization it can remove an admin, provided the request carries the right credential. A few Console organizations are an exception: there the request returns a 400 error with any credential. In a Claude Enterprise organization (claude.ai), the Admin API cannot remove admins at all, and they are removed in claude.ai organization settings at https://claude.ai/admin-settings.

His tool should branch on organization type, attempting the API removal for Console clients and showing Enterprise clients that link.